An operations administrator at a furniture retailer, Dele, has colleagues asking to use what he has built in Claude Cowork. Before handing anything over, he wants guidance on working carefully, checking his work, and passing it to the group.

Claude Academy's course "Introduction to Claude Cowork" addresses this in the part titled "Sharing and safety in Claude Cowork". The lesson "Best practices for working safely" covers safe ways of working. "Validating skills for plugins" covers checking skills for use in plugins; the course presents skills as a way to teach Claude Cowork your way of working and plugins as a way to encode a team's expertise. "Share what you build with your team" covers passing the results to colleagues. Dele can take the three lessons in their listed order: safety first, validation second and sharing third.